Low severity fits a vulnerability with three or more preconditions or local-only access; medium fits one or two preconditions or an authenticated path; critical or high fits unauthenticated remote access with no preconditions at all. These cutoffs are only a starting point, and teams should tune them to their own system. Before picking a level, the model should spell out an answer to every rubric question, so a label alone ("SQL injection, so critical") does not drive the score upward. Anthropic gives this scoring advice in "Using LLMs to secure source code," its May 2026 guide to working with Claude Opus.